**A coworker can't install our Claude Code plugin, while mine is already installed but shows "failed to load". The wording differs, though both mention the marketplace directory. Same cause?**

Yes, both come from the check that a marketplace entry's source path resolves inside the marketplace's own directory. At install time, `claude plugin install` reports a message that begins:

```text
Cannot install my-plugin@my-marketplace: its marketplace entry path does not stay inside the marketplace directory
```

When an already-installed plugin's entry fails that check, `claude plugin list` marks it `failed to load` and prints:

```text
Plugin source path refused: ./my-plugin does not stay inside its marketplace directory. Check that the marketplace entry has a plain relative path.
```